Giving a deployed agent access to a private GitHub codebase takes both the repository's URL and a GitHub token for cloning, whereas for a public repository the token is optional. In Managed Agents on the beta Claude API, the clone lands in the session's container at `/workspace/<repo-name>` unless `mount_path` names another location. The URL goes in `url` and the token in `authorization_token`, both on an entry of type `github_repository` in the `resources` array sent to `POST /v1/deployments`.

```json
{
  "type": "github_repository",
  "url": "https://github.com/example-org/public-repo",
  "mount_path": "/workspace/code"
}
```